A biostatistician named Tom once asked a chatbot for an analysis and got a confident number with no way to see how it was reached. He stopped using AI for real work after that. AI Fluency for Scientists (beta), a Claude Academy course for working life scientists, addresses his objection directly. One of its three learning outcomes is asking for answers you can check, with the code, the assumptions and the sources shown. The other two outcomes are getting help analyzing sensitive data without sharing the data, and handing off a whole workflow and then testing whether the result can be trusted. Tom can work through the 40 lessons in about 3 hours, mostly as hands-on exercises in Claude.